# Three routes to the `ant` binary, compared

`ant` is the command-line tool (CLI) used in the getting-started examples for Claude Managed Agents, which is in beta. You need it to sign in with `ant auth login`. You also need it to run the CLI examples when you authenticate with a Claude API key, since the key does not replace the installation.

| Route | Where it applies | What to watch |
| --- | --- | --- |
| curl script | macOS, Linux, Windows Subsystem for Linux (WSL) | A sign-in made in WSL is found by code run in WSL |
| Homebrew | macOS | Listed for macOS alone |
| `go install` | Installing from source | Go 1.26.11 or later; `PATH` may need an entry |

**Script.** One command covers all three of its systems:

```bash
curl -fsSL https://platform.claude.com/install/ant.sh | sh
```

Windows users can run this command inside WSL. After signing in with the CLI there, they should execute their code in WSL as well, so that it locates the sign-in.

**Homebrew.** Mac users have this alternative to the script:

```bash
brew install anthropics/tap/ant
```

**Source.** Confirm that your Go version is at least 1.26.11, then run:

```bash
go install github.com/anthropics/anthropic-cli/v2/cmd/ant@latest
```

The resulting binary lands in `$(go env GOPATH)/bin`. When that directory is missing from your `PATH`, append it:

```bash
export PATH="$PATH:$(go env GOPATH)/bin"
```

Any one of the three routes is enough.